Once a Ruby tool class exists, something still has to run it as the conversation with Claude proceeds. The Anthropic Ruby SDK can do that work for you through its tool runner, `anthropic.beta.messages.tool_runner`, a method under the `beta` namespace. Given a client named `anthropic` and an `Anthropic::BaseTool` subclass named `Calculator`, this code runs the loop and prints the content of every message by way of `each_message`:

```ruby
runner = anthropic.beta.messages.tool_runner(
  model: Anthropic::Model::CLAUDE_OPUS_5_6,
  max_tokens: 1024,
  messages: [{role: "user", content: "What's 15 * 7?"}],
  tools: [Calculator.new]
)
runner.each_message { |message| puts message.content }
```